**Comparison: prototype versus production platform, as Lovable's Code with Claude session framed it**

The description of the Code with Claude session "How Lovable vibecodes production software at scale" set two activities side by side. The first was vibecoding a prototype, meaning producing it by prompting an AI model. The second was operating a platform for other people's software.

| | Prototype | Production platform |
|---|---|---|
| Activity | Vibecoding | Running a platform |
| Result | A beautiful, working prototype | Production software shipped by non-developers |
| The description's verdict | "easier than ever" | "a different engineering problem" |

The speaker, Lovable Cofounder and CTO Fabian Hedin, dealt with the right-hand column. He walked through the systems that Lovable built so that Claude runs reliably at consumer scale, and the description listed three topics for that walkthrough.

One topic was a fleet-learning layer, the description's name for the part of Lovable's systems that catches coding mistakes. Another was an eval loop, with "eval" short for evaluation, which gates every model release. The remaining topic was how to keep Lovable itself improving.

Each of the three had a different object. The fleet-learning layer was concerned with mistakes in code, the eval loop was concerned with releases of the model, and the last topic was concerned with the Lovable platform. All three were presented under the production problem rather than the task of making a prototype.